**Making an MCP App view eligible for the side panel**

Claude, on the web and in Claude Desktop, reports the mode `fullscreen` for a view in the side panel. An MCP App view that declares its modes but leaves `fullscreen` out remains in the conversation, even if its `ui://` resource has `preferredDisplayMode` set to `fullscreen` to ask for the panel. An empty declaration has the same result. To fix this cause, add the mode to `availableDisplayModes`, which the view's script passes in the second argument of the `App` constructor from the MCP Apps SDK:

```js
{ availableDisplayModes: ["inline", "fullscreen"] }
```